An organization's usage tier on the Claude API can change. After the automatic initial placement, the organization can move to a higher tier over time. A tier holds the spend limits (maximum monthly cost) and the rate limits (maximum requests per minute and tokens per minute) that the API enforces. A second path also exists: the organization can request higher limits, as described under "Requesting higher limits" in the Claude Platform documentation.